**Q: I tried adding our team's private plugin marketplace in Claude Desktop and got "Repository not found or not accessible." The repo definitely exists. What now?**

In Claude Desktop on third-party (3P), that message means that the marketplace's host refused access or that the address is wrong, so start by checking the address. Versions before 20.24353.0 report the same problem as "This marketplace could not be accessed. Private repositories are only supported using the GitHub owner/repo format."

If the address is right, the host refused access. To give users the plugins of a private marketplace, your administrator adds it to `allowedPluginMarketplaces` in the managed configuration, together with a marketplace credential.